**Explicit `"fast"` on an entry, in both fallback methods**

An explicit `speed: "fast"` makes a fallback entry fast only, whether the Claude API retries the refused request (server-side fallback) or the SDK middleware does (client-side fallback). Server-side fallback attaches two failure outcomes to it. If the entry's model has no fast mode, the whole request returns a 400 error. If your fast mode limit on that model is 0 or already reached, the previous refusal is what you receive.